A developer of an internal support agent notices that its replies arrive quickly at the start of a session and more slowly after it has opened several large files, even when the latest step is trivial. The cause to examine is prefill, the processing of the input context. Prefill latency scales with context length. An agent that lets tool results accumulate without context management pays to process the entire accumulated context on every turn. In the baseline run of the Claude Cookbook's context engineering notebook (March 20, 2026), context was 1,058 tokens on turn 1 and 335,279 tokens on turn 5. When the pile consists mostly of old file contents, tool-result clearing in the Claude API addresses it by dropping results that can be fetched again while retaining the record that the call took place.